Scores from repeated runs of a test case sit inside the test case's own record in a hillclimb `state.json` (claude-api skill eval reports, schema v2). Each version under comparison, called a variant, gets its own list of per-repetition records there, and a list with nothing in it is valid. That mapping is the mandatory `results` field on `Example`, and the list elements have the type `RepResult`. Below, `v1` has no repetitions for the case.

```json
"results": {
  "baseline": [{ "scores": { "correct": 1 } }],
  "v1": []
}
```